While generating typed code for a hotel chain's booking bot, a backend engineer notices pairs of similar names in the Claude Messages API reference for the browser toolset, one ending in "Input" and one ending in "Config". She needs to know which one holds the settings for a tool.

The "Config" objects do. The API defines per-action config override objects for the toolset's members: `BrowserTripleClickConfig` holds `triple_click`'s config overrides, `BrowserTypeConfig` holds those of `type`, and `BrowserWaitConfig` holds those of `wait`.

The "Input" objects describe something different, the arguments of one call inside a `tool_use` block. `BrowserWaitInput`, for example, carries the `duration` in seconds, and `BrowserTypeInput` carries the `text` to type. Per-member configuration for `browser_toolset_20260801` is gathered in `BrowserToolsetConfigs`, keyed by member name, and a member's defaults apply when its key is absent.